**Running the Go tool loop to the final answer**

*Q: I have a runner from `client.Beta.Messages.NewToolRunner`. I don't care about the intermediate steps and just want Claude's answer. What do I call, and what comes back?*

`RunToCompletion` covers that one-shot case in the Anthropic Go SDK's beta tool runner. It runs the tool loop until Claude produces a final response:

```go
message, err := runner.RunToCompletion(context.Background())
if err != nil {
    log.Fatal(err)
}
```

You get two values, a `*BetaMessage` and an error. The result is not a string: `message.Content` is a `[]BetaContentBlockUnion`, a slice of content blocks. To get the text out, narrow each block with an `AsAny()` type switch and match `anthropic.BetaTextBlock`.